A reader of a launch review memo can tell where a citation came from by its tag. One that arrived in the PRD (the product requirements document under review) or in seed materials stays `[user provided]`, and one found by web search stays `[web search — verify]`. Anything retrieved by a tool shows that tool: `[Westlaw]`, `[CourtListener]`, `[regulator site]` or the MCP tool name. Claude is given this labeling scheme by the launch-review skill of the product-legal plugin in Anthropic's claude-for-legal repository.